**Q: Fable 5.2, quicker output, same model. Options? Catch?**

Fast mode is the option, and the catch is price. It delivers faster output from Claude Fable 5.2 (`claude-fable-5-2`) in Messages API requests, and it's billed at premium pricing. You stay on the same model and pay more for the speed. For context, Claude Fable 5.2's comparative latency is rated Moderate within the current lineup, and its base price is $8 per million input tokens and $40 per million output tokens. Check fast mode's premium rates before you enable it, so that you know what the faster output costs for your traffic.